**So in the Code Modernization plugin the number keys drive the review deck, but the pane's own buttons need a click or a focus change. Have I got that right?**

That's correct. Hotkeys work in the band above the prompt, where the business-rule review deck appears, and the deck's digit keys respond from an empty prompt. The buttons of the early-access live progress pane are handled differently. You either click them, or press `ctrl+x tab` to give the pane the keyboard and then use Tab and Enter. On a terminal that is tall enough, the pane prints this as a hint under its buttons.